On both the Claude API and Claude Platform on AWS, serving custom tools (tools your own code runs) from a self-hosted sandbox worker is available as a beta. The capability belongs to Claude Managed Agents, so it shares that product's beta status. The beta header that identifies it is `managed-agents-2026-04-01`.